To clone with a short-lived credential tied to the session's identity, a Claude Code self-hosted runner's `checkout` lifecycle hook can rely on your own credential service. That service issues the credential for the identity named in the session token's `act` claim, using `act.sub` as the key and working even when `act.email` is absent. Before anything is issued, check the token with any standard JWT library and the JWKS endpoint found under `CLAUDE_RUNNER_API_BASE_URL`. The token arrives in `CLAUDE_CODE_SESSION_ACCESS_TOKEN`. When a self-hosted Agent Proxy is in front, only a directly registered runner allows that check. Self-hosted environments are in public beta for Team and Enterprise plans.